A terminal coding helper rebuilds its system prompt on each request with the current date and git branch. Once a user switches branches, requests can fail with a 400 error.

On Claude API models with preserved thinking, such as Claude Opus 5.5, editing `system` or earlier messages can invalidate later thinking. The helper should build `system` and the first message once and send them unchanged every time. An updated value goes in its own text block of the user message about to be sent, after any tool results:

```json
{
  "role": "user",
  "content": [
    { "type": "text", "text": "Environment update: the current branch is now release-2." },
    { "type": "text", "text": "Run the tests again." }
  ]
}
```

The value is stated only when it changes and is left there afterward. Dates, files, and other context are handled the same way.